**Building a research agent on Managed Agents. How do I decide which sites go on the allowlist for the web tools?**

There are two lists to write. Claude Managed Agents (beta) has two web tools, `web_search` and `web_fetch`, and each takes its own `allowed_domains` allowlist. Both should have one, and you fill them by asking a different question for each tool:

- For `web_search`: which sites do I want results from?
- For `web_fetch`: which sites does the agent need? List those and no others.

For your research agent, the search list holds the publications whose results you want, and the fetch list holds only the sites that the task requires. The field is `allowedDomains` in Java and PHP and `AllowedDomains` in C# and Go.